Ingrid maintains an internal refactoring agent and wants a debug log of every tool Claude asks to run, with the arguments. So far she has been searching printed messages with regular expressions, which miss multi-line arguments.

The Python Agent SDK already gives her this in structured form. `ToolUseBlock` is the tool use request block, a dataclass with three fields:

```python
@dataclass
class ToolUseBlock:
    id: str
    name: str
    input: dict[str, Any]
```

`id` identifies the request, `name` is the tool, and `input` is a dictionary of the arguments, so no text parsing is needed. For each content block, Ingrid checks `isinstance(block, ToolUseBlock)` and logs `block.id`, `block.name`, and `block.input`. The block describes the request only; the outcome of the execution comes in a separate `ToolResultBlock`.